A tool call in a bakery chain's claude.ai chat shows a script writing a temporary sales table and fetching flour prices. The developer building a reproducibility notebook wants that table, plus a list of every server contacted.

Neither is available from the Compliance API for Claude Enterprise. When a chat continues in a session in the cloud, some files stay inside the session, such as the intermediate files a script writes. They appear in neither `files` nor `generated_files`, and no endpoint downloads them. Only files that Claude gave the user can be retrieved.

Connections have a similar limit. No endpoint lists what the session tried to reach. Network activity is visible only through the tool calls and results that the endpoints return, so the notebook can quote `tool_use` inputs and `tool_result` outputs from Get chat messages without presenting them as a full connection list.